The Design canvas guide of the `k12-lesson-plan-creation` skill, a file named `claude-artifact.md` in anthropics/k12-teacher-skills, says that a number line or other drawing must keep its end labels and marks inside its own box with room to spare, since whatever touches the edge is cut off. The guide also instructs Claude to draw cut-outs at true size and to put nothing on a page that only works on a screen.